**Prerequisites for the "Automatic context compaction" recipe**

The Claude Cookbook recipe "Automatic context compaction", published November 24, 2025, teaches SDK-based compaction of conversation history with the Anthropic Python SDK's `compaction_control` parameter. It lists three required tools:

- Python 3.11 or higher
- An Anthropic API key
- Anthropic SDK version 0.74.1 or later

Readers are also expected to arrive with a basic understanding of agentic patterns and tool calling.